The "signed off by" column stays empty in a report that a robotics company's developer generates from Claude Enterprise. The rest of the Security posture data arrives, so he fills in names from memory.

His Enterprise Admin API key holds `read:compliance_org_data`, the scope that reads Security posture along with organization metadata and effective settings. Seeing who made a Security posture attestation takes more. Either of these setups allows it:

* `read:org_audit` by itself, which only the primary owner can put on a key
* `read:compliance_user_data` together with `read:compliance_org_data`

Two conditions apply. The key reads the attester only where the endpoint returns that information for the organization, so the right scopes don't guarantee a name. Compliance API scopes also work only while the Compliance API is on. Adding `read:compliance_user_data` widens the key as well, since it reads chats, files, projects, artifacts, and session transcripts.